**`ZoomVideoSDKRawDataMemoryModeHeap`**

`ZoomVideoSDKRawDataMemoryModeHeap` is the heap memory mode for raw data in the Zoom Video SDK for Windows. It should always be assigned to three initialization fields: `videoRawDataMemoryMode`, `shareRawDataMemoryMode` and `audioRawDataMemoryMode`. The alternative, stack mode, can cause issues with large video frames. The fields are set on `init_params`, the `ZoomVideoSDKInitParams` object passed when the SDK is initialized.

```cpp
init_params.videoRawDataMemoryMode = ZoomVideoSDKRawDataMemoryModeHeap;
init_params.shareRawDataMemoryMode = ZoomVideoSDKRawDataMemoryModeHeap;
init_params.audioRawDataMemoryMode = ZoomVideoSDKRawDataMemoryModeHeap;
```